Sorting her findings by damage, an engineer on a fleet-maintenance agent running Claude Fable 5.1 puts rolling truncation first, because it wipes out the most reasoning. Below it sit a live counter in the system prompt and drift from a round trip through the app's own message types.

Each of these edits invalidates later `thinking` blocks, since preserved thinking on Claude Fable 5.1 ties a block to everything sent before it. A preserved-thinking migration orders the work differently. Every cause gets a severity tier from 0 to 4, and the tier belongs to the cause rather than to any single conversation. Ranking goes by tier first, and reasoning lost decides the order only inside a tier.

The counter and the drift are both tier 1 (accidental), so lost reasoning ranks them against each other. Truncation is tier 3 (recurring), which keeps costing and is measured before deciding.